OAuth, configured as the MCP spec describes, should be required on every MCP server behind MCP Tunnels (private beta). The tunnel and TLS layers protect the transport, and if they are ever compromised, OAuth at the application layer still prevents unauthorized tool invocation. SSO for the claude.ai organization is a second recommended control. Tunnel tokens are generated from the claude.ai Console, and with SSO enforced, the identity provider's session controls govern admin sessions.